Borderline calls get flagged in the paging log of Anthropic's On-Call Kit, the file that records each page or no-page decision. For such a case, the entry states that it was resolved toward paging per the tier-ambiguity rule and finishes the sentence with a reason after "because". When nothing was ambiguous, the entry simply says "none". The place for either statement is the Ambiguity field, the third of five fields in the entry format of `templates/paging-log.md` in anthropics/oncall-kit.